The on-call engineer for an online furniture store's shopping assistant sees log entries saying that a conversation's earlier content differs from the previous request. She cannot tell which are bugs and which are the app's own summarization.

The assistant calls Claude Sonnet 5.5 through the Claude API, and that model has preserved thinking. Each `thinking` block's `signature` records the prefix: the `system` prompt, the `tools` and all earlier messages. Edits to the prefix lose the later reasoning (`drop_block`) or fail the request (`error`).

Compaction should be named in the logs as the one sanctioned boundary where the prefix legitimately changes. In Python that can be a single line:

```python
log.info("compaction_boundary conversation=%s", conversation_id)
```

A prefix change at a labelled boundary is expected. One that appears anywhere else, such as a trimmed tool result or a re-rendered prompt, deserves investigation.